A finance manager reviewing an engineering budget wants to know whether very long prompts cost the same per token as short ones. They do not.

When Anthropic launched 1M token context for Claude Sonnet 4 in August 2025, its pricing on the Anthropic API had two levels, set by prompt length. MTok means one million tokens.

| Prompt size | Input | Output |
|---|---|---|
| 200K tokens or fewer | $3 / MTok | $15 / MTok |
| Over 200K tokens | $6 / MTok | $22.50 / MTok |

A prompt of exactly 200K tokens stayed at the lower rates. Once a prompt passed 200K tokens, input was priced at $6 per million tokens and output at $22.50 per million tokens. Anthropic said it adjusted pricing above that threshold to account for increased computational requirements.